Mei's alerting rule pages her whenever an employee's personal Claude account fails to move into the company organization. One alert turned out to concern someone whose data had arrived last week.

The Compliance API lets her tell these cases apart. Each `account_migration_failed` record from `GET /v1/compliance/activities` can include `failure_reasons`, and five of its values matter here:

- `already_member_of_target`: the migration already happened.
- `already_migrating`: another migration of the same account is in progress.
- `migration_failed`: an error stopped the migration.
- `anthropic_staff_action`: Anthropic staff stopped the migration.
- `migration_blocked_redacted`: a stand-in for every reason that is not shared with the organization.

Mei routes the first two to a daily digest and keeps paging on `migration_failed`. For `migration_blocked_redacted`, her alert says only that the reason was not shared, since the value does not reveal which reason applied.